The hiring-screener skill in Anthropic's Small Business plugin hands a new hire off to the `payroll-prep` skill and Gusto with six values: legal name, start date, pay rate and basis, classification (employee or contractor, exempt or non-exempt), work location, and pay schedule. Its instruction to Claude is "Never create a payroll record automatically." Claude is to show the values, get the owner's explicit yes on each, and only then hand off. The stated reason is that wage, classification and start date carry legal and tax consequences, and a misclassification is expensive to unwind months later.